**I stripped the thinking blocks and nothing broke**

Q: I filter out the thinking blocks before sending tool results back to Claude Sonnet 5.5, keeping only text and tool_use. The Claude API returns a normal response with no error. So they're optional, right?

A: The API does accept a replayed assistant turn with its thinking blocks removed, which is why no error appears. Acceptance doesn't mean nothing was lost, though. Those blocks hold the reasoning Claude Sonnet 5.5 did before it called the tool, and without them it continues the task with that reasoning gone. Keep them. The simple approach in the Python SDK is to remove your filter and resend the assistant content as it arrived:

```python
messages.append({"role": "assistant", "content": response.content})
```

Then add the user turn containing your `tool_result` blocks.